`max_tokens` caps how much Claude Opus 5.6 can output, and for compaction, the beta feature that summarizes a long conversation, it should be 16,000 or higher. Anthropic's testing showed why: at 4,096 the model often returned no summary for a long conversation, and its summaries were longer than those Claude Opus 5.5 wrote. The SDKs spell the field differently:

```text
Java, PHP: maxTokens
C#, Go:    MaxTokens
```

At `xhigh` or `max` effort the minimum rises to 64,000, and the response should be streamed.